**`ip_allowlist_too_many_ranges` and `ip_allowlist_range_too_broad`**

Both codes are HTTP 400 errors from the Claude API's beta Replace IP Allowlist endpoint, `POST /v1/organizations/ip_allowlist`. `ip_allowlist_too_many_ranges` means the request would grow the organization's list past 1,000 ranges. That limit holds even though the `ip_ranges` array in the request body has a `maxItems` of 5000. `ip_allowlist_range_too_broad` means a range the request adds is wider than allowed: a new range can be no broader than `/8` in IPv4 or `/32` in IPv6.